**Three emSign roots and AAA Certificate Services are absent**

An operator looking through the root certificates in a Claude Managed Agents self-hosted sandbox on Kubernetes will not find AAA Certificate Services. Three emSign roots are also missing: emSign Root CA - C1, emSign ECC Root CA - C3 and emSign ECC Root CA - G3. Neither of the two images in this recipe carries any of the four, because both leave them out of their trust store, the collection of roots that programs in the image read when connecting over TLS.